**Claude Code worked at the office, but at home I get a 403 about my IP address. I sign in with my company Claude account. What's going on?**

Your Claude Enterprise organization has its IP allowlist (beta) turned on, and your home network isn't among the allowed ranges. Claude Code is covered when you sign in with your Claude account, and it shows a blocked user a 403 API error with this message:

```
Your IP address isn't in this organization's allowed range.
```

To get working again, connect through a network that is on the list, such as the company VPN if its addresses are listed. Owners and primary owners are the ones who set up the list.